**Q: Sent identical text to Haiku 4.5 and Sonnet 5. Sonnet reports noticeably more input tokens. Bug?**

That is expected. Claude Sonnet 5 and Claude Opus 5 use a newer tokenizer (the part of a model that splits text into tokens), and it produces approximately 30% more tokens for the same text than the previous tokenizer, which Claude Haiku 4.5 uses. Because the Claude API bills by the token, a count taken on Haiku 4.5 will understate what Sonnet 5 or Opus 5 processes for that text. The 30% figure is approximate, so when you work out costs, take `input_tokens` and `output_tokens` from the `usage` block of each model's own Messages API response.